**Our Claude calls run through Amazon Bedrock. It's still Anthropic's model, so why don't we get Access Transparency records?**

Coverage depends on who operates the platform. Amazon Bedrock is partner-operated, and Access Transparency, Anthropic's record of human access to customer content by its personnel, doesn't cover partner-operated platforms. Claude Models on Google Cloud (Google managed) is excluded for the same reason. On either one, turn to that platform's own transparency controls.

Be careful with similar names. Claude Platform on AWS and Claude Models on Google Cloud (Anthropic managed) are separate offerings, and Access Transparency can turn on for workspaces there.